More than 150 countries, four plans, and no waitlist: those were the availability terms Anthropic announced when its proactive work agent app came out of research preview. The four plans are Pro, Max, Ultra, and Team. Anthropic named the European Economic Area (EEA), the UK, and Switzerland as the places it was working to reach next. The app in question is Claude Duet.